In the routing code of a patent-drafting assistant, a flag named `applied` decides where each client's Claude API requests go. The developer sets it as soon as a client submits its form to Anthropic.

Submitting is the wrong trigger. When end customers (the vendor's clients) apply to Anthropic for zero data retention (ZDR) on Covered Models, the first step is to create and test two workspaces: one with ZDR and one with 30-day retention. On this path, "eligible" for the ZDR workspace means that Anthropic approved the end customer. Until that happens, all of the client's requests to the models that the Platform Zero Data Retention terms cover go through the workspace with 30-day retention, and review can take several weeks. The flag should track approval instead. Where Anthropic has given the vendor a later date for a specific model, that model's traffic is separated by that date.